Whether to reuse a single-cell reference model depends on what exists and how similar the new data is. Without any pre-trained model, the advice is to train scANVI from scratch; with query data that differs greatly from the reference, retraining should be considered. In the two remaining cases scArches (single-cell architecture surgery) applies: query mapping places a query on an existing atlas, and model surgery extends an atlas with new data. This guidance comes from `scarches_mapping.md` in the scvi-tools skill of Anthropic's bio-research plugin.